Eligible customers' Claude traffic should stay off a cloud platform, and zero data retention (ZDR) shouldn't be counted on there, until your Anthropic account team confirms that ZDR is on. The team might need to arrange access in advance, and Amazon Bedrock might add an opt-in at AWS following acceptance. So on any cloud platform, the conversation with the account team comes before your company accepts the Platform Zero Data Retention terms.